# Troubleshooting: a developer's cost is absent from their group's total (Claude apps gateway)

**Symptom.** The Claude apps gateway logs a `spend.metered` event in its audit log for each request that counts toward spend. You total the `cents` field for each `billing_group` value, and one developer's usage doesn't appear under their team.

**First step.** Pull that developer's `spend.metered` events that lack a `billing_group` field. On each one, look for a second field, `billing_group_ignored`. Whether that field is present tells you where the fault lies.

**Noise to discard.** Claude Code runs a usage-limits check, for example at startup, and that check produces its own event. It carries no group and shows one output token at most. It isn't evidence of a problem, so ignore it.

**Cause: `billing_group_ignored: true`.** The request named a group, but your identity provider (IdP) didn't send that group for the developer. The name comes from the `attributionProject` key in the developer's Claude Code settings. Compare its value with the `groups` array that the admin API returns for them:

```
GET /v1/organizations/spend_limits/effective
```

That array lists the developer's last-seen IdP groups. The `attributionProject` value must be spelled as the IdP sends it, letter case included. If Microsoft Entra ID sends group Object IDs, the value must be the group's Object ID.

**Special case: Microsoft Entra ID.** Entra omits groups for a developer who belongs to more than 200 of them. Configure Entra to send fewer groups, and make sure that the groups your settings name are among those it keeps sending.

**If the field is absent.** An event with neither field points to the developer's setup instead: the setting, the Claude Code version, folder trust, the age of the sign-in, or Claude Desktop's Code tab.